The Google managed version of Claude Models on Google Cloud departs from Claude API naming for models older than the Claude 4.6 generation, where it places `@` before the snapshot date:

```text
claude-{name}-{major}-{minor}@{YYYYMMDD}
```

Claude Haiku 4.5 is thus `claude-haiku-4-5@20251001` there, while the Claude API writes a hyphen: `claude-haiku-4-5-20251001`. Models of the 4.6 generation and later have no date to separate, and their ID format is the same as on the Claude API.